Tomasz maintains data-import scripts for a furniture wholesaler and goes back and forth with AI many times a day. He wants a simple habit for these ordinary exchanges, something smaller than a team policy.

The inner loop of the 4D Framework for AI Fluency, taught in Claude Academy's AI Fluency for Builders course, is meant for this. It guides daily AI interactions and pairs two of the framework's four competencies, Description and Discernment. Description means communicating clearly what you need and how you want AI to approach it. Discernment means evaluating what comes back before you act on it.

For Tomasz, that means stating what a supplier-file script must do and how he wants it written, then judging the result before he runs it. The remaining two competencies, Delegation and Diligence, form the outer loop for bigger decisions.